**When `tool_options` are sent (Anthropic Ruby SDK)**

`tool_options` declares extra tool definition properties on an `Anthropic::BaseTool` subclass in the Ruby SDK. The options are sent whenever the tool is passed in `tools:`, whether to `create`, to `stream` or to the beta tool runner. In the example, `strict: true` guarantees schema-conformant tool calls, and `cache_control: {type: :ephemeral}` puts a prompt-caching breakpoint after this tool.

```ruby
class Calculator < Anthropic::BaseTool
  doc "i am a calculator and i am good at math"
  input_schema CalculatorInput
  tool_options strict: true, cache_control: {type: :ephemeral}
  # ...
end
```